**Q: If I update our company name through `/employment-legal:customize`, that stays local to the employment plugin, doesn't it?**

It doesn't. Company name is part of the shared profile, along with industry, jurisdictions, practice setting and stage. The `customize` skill in Anthropic's anthropics/claude-for-legal repository directs Claude to write changes to those fields to `~/.claude/plugins/config/claude-for-legal/company-profile.md`, one level above the employment plugin's own config. That profile is shared across all 12 plugins, and the skill has Claude say so with this note:

> This change affects all 12 plugins — any plugin that reads your jurisdiction footprint now sees [new value].

An edit to any of those five fields reaches beyond employment-legal, so check that the new value is right for the other plugins too.